`Peer address` is a row in the output of Claude Code's `/status` command, shown in sessions that have cross-session messaging. It holds the session's own inbox address, the place where your other sessions on the machine deliver their messages. When Claude Code couldn't set up an inbox for the session, the row shows `unavailable` together with the reason.